**Worked example: a pattern tile request with the Image Generator plugin**

Suppose a person has added Image Generator, the shape illustration plugin made by MegaScenes, to Claude from the plugin marketplace. They write: "I'd like a geometric pattern tile of circles and triangles, repeated in a grid, in navy and cream."

**The two included parts**

The plugin's listing names two items:

- Image Generator Megascenes, a connector that connects to megascenes.com.
- `shape-composition-megascenes`, a component meant for use when the person wants a modular geometric pattern tile.

The request asks for exactly that kind of tile, so it meets the condition for `shape-composition-megascenes`.

**Mapping the request to the four elements**

The component tells Claude to assemble four things with MegaScenes. In this example they come from the person's own words:

| Element | From the request |
|---|---|
| Explicit shapes | Circles and triangles |
| Repetitions | The shapes repeat |
| Layout | A grid |
| Palette | Navy and cream |

**What the person receives**

The instruction in `shape-composition-megascenes` ends with a handoff: Claude is to give the person the tile's file link. The tile also has a place where it is kept, because Image Generator saves the modular pattern tile it assembles in the user's MegaScenes library. For this request, the result would be a navy and cream tile of circles and triangles stored in that library, along with a link to its file.